One broken credential rule in an organization's managed settings doesn't disable the others. Claude Code warns about the bad entry and goes on enforcing every valid one. If the entry's `mode` isn't one Claude Code recognizes, or its file `path` or variable `name` is invalid, the entry is removed altogether. An invalid entry that keeps a valid target and a `mask` or `deny` mode is degraded to `deny` instead, also with a warning. These rules govern managed entries under `sandbox.credentials`, the setting that shields credentials from sandboxed commands.